A desktop action can be stopped before it ever reaches your driver. In the Anthropic TypeScript SDK's beta computer toolset, each call such as a click or a keystroke first passes an approval step that accepts one answer only: `true`. Returning `false` or any other value refuses the action, and an approval step that throws refuses it too. Throwing `ToolError` is how you phrase that refusal yourself. The step is the `confirm` option given to a `BetaAbstractComputerToolset20260801` subclass.

```ts
import type { BetaComputerConfirmContext } from '@anthropic-ai/sdk/helpers/beta/toolsets';

async function confirm(ctx: BetaComputerConfirmContext): Promise<boolean> {
  return ctx.member === 'screenshot'; // ctx.member is the tool; all others are refused
}
```